Reading one response while looking at the grade of another leads to wrong conclusions about why a case failed, and that is what happens when a transcript is fetched by re-running the model separately from the scored call. An eval for a Claude-powered app avoids this by saving the transcript of the very call it graded. `/claude-api hillclimb` makes that mandatory, and for each case of each run it expects the complete transcript stored with `model`, `usage` and the grade dict.